**Filling a request field from a file with `ant`**

Suppose a system prompt lives in its own file and should become the value of `system` when creating an agent (a beta Claude API resource) with the `ant` CLI:

```bash
ant beta:agents create \
  --name "Researcher" --model '{id: claude-opus-5-6}' <<'YAML'
system: "@./prompts/researcher.txt"
YAML
```

The quoted path starting with `@` is a file reference, and it works in structured flag values as well as in stdin documents. No prefix is needed when the flag itself expects a path, as in `ant files upload --file ./report.pdf`.